Filter building and deals each have a pair of tools in Draup's connector for B2B sellers. The filter-building pair is `build_company_filters_v3` and `build_news_filters_v3`, while the deal pair is `customers_deals_v3` and `deals_get_data_count`. None of the four carries the `accounts_` or `ecosystem_` prefix found on the remaining tools. They are named in the Claude marketplace listing for Draup for Sales.